A developer at a home appliance brand promised colleagues that a trial of her new Claude review service would be unnoticeable, since it would run in shadow mode. Her scanner takes several seconds per call.

The promise doesn't hold for Inference hooks, the Claude Enterprise feature in which Anthropic asks her AI security server for allow or deny verdicts. Two waits remain in shadow mode. With **Validate tool calls** on, a response that produces a tool call frame waits until its verdict arrives. With file checks on, every checked upload waits for its verdict. Colleagues who attach files or trigger tool calls will feel those seconds during the trial.

Enforcement widens the effect, adding the server's round trip to every governed request in the organization. She should speed up the verdict path and load-test the server before any rollout to a large organization.